Amira's closed-loop system is the design Amira Learning uses for student conversations in its AI reading tutor. In Anthropic's case study, Chief AI Scientist Ran Liu explained that Amira selects from a curated set of dozens of possible responses after each student turn. Those responses are pre-generated and carefully reviewed offline using Claude. Liu said the design "enables dynamic and engaging interactions while maintaining strict control over educational quality and safety."